The draft-content skill in the marketing plugin of Anthropic's anthropics/knowledge-work-plugins repository includes SEO (search engine optimization) steps for blog posts, landing pages and other web-facing content. Claude is to suggest a primary keyword based on the topic and recommend placing it in the headline, first paragraph, subheadings and meta description. The skill also has Claude suggest internal and external linking opportunities, recommend a meta description under 160 characters, and note opportunities for image alt text.